`github_repository` is the resource type that mounts a GitHub repository into a Claude Managed Agents session. It is an entry in the `resources` array of `client.beta.sessions.create` in the TypeScript SDK (beta namespace). `url` identifies the repository, `mount_path` says where it is mounted, `authorization_token` supplies the token, and `checkout` selects what to check out, here the branch `main`.

```typescript
resources: [
  {
    type: "github_repository",
    url: "https://github.com/owner/repo",
    mount_path: "/workspace/repo",
    authorization_token: process.env.GITHUB_TOKEN,
    checkout: { type: "branch", name: "main" },
  },
],
```